**The `mcp` gem**

`mcp` is the Ruby gem that provides the Model Context Protocol (MCP) SDK for Ruby. It supplies classes for implementing an MCP server and for stdio transport, which carries the server's messages over standard input and standard output. A Ruby server file loads it with an ordinary require near the top:

```ruby
require "mcp"
```